Checking on a background job from an MCP server, or stopping one before it finishes, takes a single view in Claude Code. These background jobs are MCP tasks, tool calls that a server runs as tasks, announced in public beta on Nov 6, 2026. A user views and stops them in /tasks:

```
/tasks
```